The Message Batches API on Claude Platform accepts requests that include the web fetch tool, the tool that lets Claude retrieve full content from webpages and PDF documents. Web fetch tool calls made through the Message Batches API carry the same pricing as web fetch tool calls made in regular Messages API requests.